The Zoom plugin is a Claude plugin for planning, building and debugging Zoom integrations. It lives in Anthropic's knowledge-work-plugins repository on GitHub, in the `partner-built/zoom-plugin` directory. Its README says it helps choose the right Zoom surface, shape implementations and debug failures. One of its skills, `zoom-apps-sdk`, includes an example guide on Collaborate mode, the Zoom Apps feature that shares app state across meeting participants in real time. That guide is the file `skills/zoom-apps-sdk/examples/collaborate-mode.md`.